An airline's crew-scheduling team connects Claude to internal tools and wants to restrict where the connecting pods can send traffic. Their network also sends outbound connections through a forward proxy at `10.20.0.15`, port 3128.

The Helm chart for an MCP tunnel in Claude Enterprise has an egress policy for this goal. It is optional, and a team that doesn't use it leaves `networkPolicy` out of `values.yaml`. This team turns it on with `enabled: true`. Connections to Anthropic use the forward proxy, so the `anthropic` key takes that proxy's IP ranges and port:

```yaml
networkPolicy:
  egress:
    enabled: true
    anthropic: {port: 3128, cidrs: [10.20.0.15/32]}
    mcpServers:
      - {cidr: 10.0.12.7/32, port: 9000}
```

With the policy in use, the team also lists its own MCP servers under `mcpServers`, as the last two lines show for one server.